`BaseAnthropicTool` is the class that all tools in Anthropic's Computer Use Demo quickstart (`anthropics/claude-quickstarts`) must inherit from. When creating a new tool, a contributor subclasses it and implements the `__call__` and `to_params` methods. The tool uses an appropriate result type, chosen from `ToolResult`, `CLIResult`, or `ToolFailure`. The contributor also adds comprehensive tests and documents the tool's parameters and return types.